Wanting less deliberation on simple prompts, a Ruby developer might try to switch thinking off or cap it with a budget. On Claude Opus 5.5, Claude Opus 5.6 and Claude Sonnet 5.6 the Claude API rejects both attempts. Sending `thinking: { type: "disabled" }` gets a 400 no matter which effort is chosen, and a thinking budget gets a 400 too. Dropping the `thinking` argument does not help either, since omission means `{ type: "adaptive" }` on these three models. The setting that does change how deeply they think is `output_config.effort`.